**How far a write approval reaches in a Claude Desktop task or chat**

To let Claude keep using a local Microsoft 365 connector write tool until the current task ends, the user picks **Allow for this task** in the prompt. To extend permission to future tasks too, the choice is **Allow for all tasks**, which reaches scheduled task runs in the Claude tab as well when the administrator has not set `mcpScheduledTaskApprovalLifetimeDays`. Both buttons need Claude Desktop 20.12914.0 or later and are unavailable for eleven tools: the eight send tools plus `outlook_delete_event`, `outlook_respond_to_event` and `outlook_set_vacation`. An email Claude reads may then cause further calls with nobody asked.